**Q: We swapped Opus 4.6 for Opus 4.7 in our coding setup and our token counts look different. What changed?**

Anthropic pointed to two changes in Claude Opus 4.7 that affect token usage. The first is an updated tokenizer. The second is a tendency to think more at higher effort levels (the setting that trades reasoning against latency and token use), especially on later turns in longer sessions. Because of these two changes, Anthropic wrote on April 16, 2026 that replacing Opus 4.6 with Opus 4.7 can take some tuning to reach the best performance. It added that a few tweaks to prompts and harnesses can make a big difference.